`frame-ancestors` is the Content Security Policy (CSP) directive that lets Zoom's embedded browser load a Zoom App. The Zoom Apps security guide in the partner-built Zoom plugin (anthropics/knowledge-work-plugins) marks it as critical and warns that the browser blocks the frame when the directive is absent. In Express it is set like this:

```javascript
res.setHeader('Content-Security-Policy',
  "frame-ancestors 'self' zoom.us *.zoom.us"
);
```